A technical product lead splits his day between two AI tools and has two complaints: drafts don't sound like him, and background notes get left behind when he switches. Sejal Parikh, Staff Product Manager at HubSpot, described a setup for both in Anthropic's Q&A on Claude Cowork. For voice, Parikh uses a writing style guide skill, a reusable piece of guidance for Claude, and said it "keeps every draft sounding like me." For continuity, Parikh keeps context in one place, an Obsidian vault: "My context lives in my Obsidian vault, so I move between Claude Code and Cowork without losing anything." Cowork is the product that gives Claude access to local files and lets it complete tasks autonomously, aimed at non-technical knowledge work.